The SSH connection dialog in Claude Desktop changed in v18.19841.1 (2026-12-01) to show Password saved and Forget whenever a password was saved for the connection. This covered a password that had been kept after the user's organization turned saved SSH passwords off. Selecting Forget deletes the saved password.